**Q: Newbie question: people say to keep history "append-only" for Claude Fable 5.2. What does that mean in practice?**

It means that you only add to the end of the conversation and never alter what was already sent. Claude Fable 5.2 checks each `thinking` block against everything that came before it, and by default an edit to that earlier content makes the request fail with a 400 error.

If your code builds the `messages` array, follow three rules:

- Set `system` and `tools` when the session starts and freeze them.
- Make later instruction or tool changes by adding `role: "system"` messages, on platforms where mid-conversation system messages are available.
- Shorten long contexts on the server, with compaction or context editing, instead of cutting turns in your client.